# Line by line: `helper.conf` for Claude API access through Idira SWA

The Anthropic SDK can get a workload's JWT-SVID (the short-lived SPIFFE token that Idira Secure Workload Access, SWA, issues) in two ways. A token provider fetches it within application code. Otherwise spiffe-helper maintains it in a file that the SDK reads. This is the Kubernetes configuration for the file approach:

```text
agent_address = "/tmp/swa-agent/public/api.sock"
cert_dir      = "/run/swa-agent/anthropic"
daemon_mode   = true

jwt_svids = [{
    jwt_audience       = "https://api.anthropic.com"
    jwt_svid_file_name = "token"
}]
```

**`agent_address`** is the SWA Agent's socket. On VMs and bare metal it becomes `/run/swa-agent/api.sock`. In a pod, give the sidecar a `hostPath` mount of `/tmp/swa-agent/public` at the identical path; the directory is mounted instead of the socket file so that an agent restart doesn't break the mount.

**`cert_dir`** and **`jwt_svid_file_name`** together place the token at `/run/swa-agent/anthropic/token`. Only the workload should be able to read it: read access is enough for any process to call the Claude API under the workload's identity.

**`daemon_mode = true`** is set on both platforms. spiffe-helper fetches the JWT-SVID, writes it, and swaps in a new one ahead of expiry.

**`jwt_audience`** is the value that the Claude federation rule lists in `match.audience`. The rule pairs it with the full SPIFFE ID in `match.subject_prefix` to admit this workload alone.

Start the program with `spiffe-helper -config helper.conf`, as the user that the workload runs as. On Kubernetes it is a sidecar container with `helper.conf` in its working directory, mounted from a ConfigMap for example; on VMs and bare metal it is a system service. Finish by checking that the workload can read `token`.